`model`, `max_uses`, `max_tokens` and `caching` are parameters on the Claude API's advisor tool definition (beta), and changing any one of them mid-conversation counts as an edit to `tools`. Removing the advisor tool is such an edit as well. An edit to `tools` invalidates the thinking blocks already present in the conversation history. When the executor model, the one that performs the task and consults the advisor, runs the prefix check, the edited request can be answered with a 400 error.